# Briefing: limits on edits made through `/employment-legal:customize`

**Subject.** The Employment Counsel plugin (`employment-legal`) in the GitHub repository anthropics/claude-for-legal includes a skill named `customize`. It exists so that a user can alter a single item in their employment practice profile, the plugin's saved configuration, while skipping both a full rerun of the cold-start setup interview and manual YAML editing. The command accepts an optional argument naming a section or describing the change, and requests such as "update my profile", "add a jurisdiction", "edit my config", "change my [thing]" or "customize" are listed as triggers. The skill also restricts what Claude may do to the profile.

**Sections stay.** No section is ever deleted. A request to "remove" a jurisdiction is met with an offer to label it `[Not currently staffed — retain rules for re-entry]`, together with a warning that moving it to `[Not configured]` drops state-specific flagging.

**Contradictions are raised.** Where an edit would make the profile inconsistent with itself, Claude is to point out the tension. One example pairs California in the jurisdictional footprint with an aggressive non-compete posture. Another pairs an aggressive risk posture with the rule "every termination goes to outside counsel".

**Verification safeguards are protected.** The skill calls three features load-bearing and says not to remove them: the pre-flight citation check, the source attribution tags, and the `[verify]` tags on cited statutes. The `[review]` flag is load-bearing as well but is handled differently, in that Claude must explain the trade-off before adjusting it.